**Activity Feed gives me `label_id` but never a name**

*Chat messages sometimes include one. Am I parsing the feed wrong?*

Your parsing is fine. In Claude's Compliance API, an entry in `purview_sensitivity_labels.labels` can include `label_name`, the Microsoft Purview label name stored inside the file. File metadata and chat messages can return that field. The Activity Feed doesn't.

"Sometimes" is also expected on the endpoints that do return it. Files uploaded before December 9, 2026 have no `label_name`, and some newer files don't store one. Key your logic on `label_id`, the label's GUID, which each entry has. Purview label reporting is in beta for Claude Enterprise organizations.